Only 1-2 features, picked from what the prospect is known to have done, are highlighted when the purpose is to present a product against that prospect's specific needs. Depth depends on who is listening, so prep includes working out whether the audience is a technical evaluator or an economic buyer. It also includes noting competitors in the prospect's stack and features they have already explored. The call-prep skill of the partner-built Common Room plugin gives these steps for the Demo call in its call-types guide.